# Troubleshooting: a structured outputs field always comes back as `{}`

**Applies to:** structured outputs on the Claude API, both JSON outputs and strict tool use (tools marked `strict: true`). The rules are described as they hold for models such as `claude-opus-5-6`; some rules and limits differ on Claude 5.5 and earlier models.

**Symptom.** The request succeeds, but one object in the response is empty every time, although the input has plenty of data for it.

**Cause.** The schema for that object names no keys. Structured outputs require `additionalProperties` to be `false` on objects, so the listed keys are the only ones Claude can return. The API accepts an object whose `properties` is empty or absent, and `{}` is then the single possible value.

**Where it comes from.** A map, dictionary, or record type lists no keys. In the Python SDK, a `dict` field is sent as an object with empty `properties`, and the TypeScript SDK does the same with `z.record()`. The Java and Ruby SDKs raise an error for such a type.

**Fix when the keys are known.** List each one, either in `properties` or as a field of the class or schema you hand to the SDK. In Python that means a nested Pydantic model, and in TypeScript a `z.object()`.

**Fix when the keys are unknown.** Replace the object with an array whose items carry a `key` and a `value`:

```json
{
  "type": "array",
  "items": {
    "type": "object",
    "properties": {
      "key": { "type": "string" },
      "value": { "type": "string" }
    },
    "required": ["key", "value"],
    "additionalProperties": false
  }
}
```